A startup founder needs her team to choose a retry policy, tick several notification channels and order three priorities, all inside one plan. The html-plan plugin's `doc-ask` block represents a decision, and it is a form, so each kind of answer has a control:

- Radio buttons pick one option.
- Checkboxes that share one `name` pick several.
- `<textarea name>` and `<input type=text name>` take text.
- `<input type=range name min max value>` is a scale.
- `<ol class="rank" data-name="x"><li data-value="a">` is a list the reader drags to rank.

When options are short, `<div class="opts-row">` sets them side by side. Her retry question uses radios:

```html
<doc-ask id="retry">
  <p>Should a failed send retry on its own?</p>
  <label><input type="radio" name="retry" value="3" checked> Yes, 3 times, 5 minutes apart</label>
  <label><input type="radio" name="retry" value="no"> No</label>
</doc-ask>
```